On Claude Models on Google Cloud (Anthropic managed), Enterprise Frontier Safeguards (EFS) places its customer-controlled resources inside Google Cloud. EFS is Anthropic's beta Zero Data Retention offering, and it writes safety data to a bucket that the customer owns. For this platform the bucket is in Google Cloud Storage. Customer-managed encryption keys, abbreviated CMEK, are in Google Cloud KMS.